**The `BetaRBACRole` object**

`BetaRBACRole` is the object that represents one RBAC (role-based access control) Role in responses from the Claude API's List RBAC Roles endpoint, `GET /v1/organizations/rbac_roles`. The endpoint is beta and limited to Claude Enterprise organizations. Each object has six fields: `type`, which is always `"rbac_role"`, along with `id`, `created_at`, `display_name`, `source` and `updated_at`.

```json
{
  "id": "rbac_role_016J8xVtKpDq3Wy9ZmN2hR4s",
  "created_at": "2024-10-30T23:58:27.427722Z",
  "display_name": "Project Editor",
  "source": {
    "type": "built_in"
  },
  "type": "rbac_role",
  "updated_at": "2024-10-30T23:58:27.427722Z"
}
```